**Can an MCP tool parameter of type `number` become an HTTP header?**

No. A Model Context Protocol tool parameter declared as `number` cannot be mirrored into a header on the Streamable HTTP transport. MCP 2026-07-28 accepts three primitive types for mirroring: string, boolean and integer. An integer qualifies only while its value stays between −2^53+1 and 2^53−1, the range that IEEE754 double-precision numbers represent safely. Position in the schema matters as well, since only properties statically reachable from the schema root are eligible. These are the MUST-level limits on where the `x-mcp-header` annotation may appear.